**Worked example: reviewing a Docker bot built on the Zoom Video SDK for Linux**

A developer has written a bot that runs in Docker and joins Zoom Video SDK sessions. A colleague reviews it against the video-sdk/linux skill of the partner-built Zoom plugin in Anthropic's knowledge-work-plugins repository. That skill names five critical gotchas: no Canvas API, PulseAudio required for audio, bundled Qt5 dependencies, heap memory mode for raw data, and virtual audio for headless use. The bot already handles the first two, and the review finds four faults.

*Qt5 came from the system.* The SDK requires the particular Qt5 libraries it ships with. The reviewer replaces the system copy by running `cp -r samples/qt_libs/Qt/lib/* lib/zoom_video_sdk/`, then, inside `lib/zoom_video_sdk`, `for lib in libQt5*.so.5; do ln -sf $lib ${lib%.5}; done` to make the symlinks.

*Heap mode was set for video only.* The skill says always to use heap mode for raw data, so share and audio get it as well:

```cpp
init_params.videoRawDataMemoryMode = ZoomVideoSDKRawDataMemoryModeHeap;
init_params.shareRawDataMemoryMode = ZoomVideoSDKRawDataMemoryModeHeap;
init_params.audioRawDataMemoryMode = ZoomVideoSDKRawDataMemoryModeHeap;
```

*No virtual audio was configured.* A Docker environment has no audio devices. Before the bot joins its session, it now assigns a virtual speaker and mic:

```cpp
session_context.virtualAudioSpeaker = new VirtualSpeaker();
session_context.virtualAudioMic = new VirtualMic();
```

*The bot expected a helper to show other people.* It called `videoHelper->startVideo()` hoping to receive participants' video, but helpers act only on your own streams, and that call starts the bot's own camera. The reviewer changes the bot to subscribe to each participant's VideoPipe.